**Q: Porting our Managed Agents code from Python to Go, with C# and Ruby services next. Do the agent field names carry over unchanged?**

Several change. For Claude Managed Agents (beta), the spellings are:

| Field | Java, PHP | C# | Go |
| --- | --- | --- | --- |
| `mcp_servers` | `mcpServers` | `McpServers` | `MCPServers` |
| `allowed_domains` | `allowedDomains` | `AllowedDomains` | `AllowedDomains` |
| `blocked_domains` | `blockedDomains` | `BlockedDomains` | `BlockedDomains` |

C# and Go also capitalize `tools`, `model`, `system` and `skills` as `Tools`, `Model`, `System` and `Skills`. Watch the MCP field, since those two languages differ there: Go uses `MCPServers` and C# uses `McpServers`. In Ruby, `system` takes a trailing underscore and becomes `system_`.